A parking-reservation app labels all of its AWS KMS keys by team, and the key behind its Claude storage bucket doesn't fit the scheme. An engineer creates a replacement key and plans to paste its ARN into the infrastructure file that Anthropic supplied.

The bucket is customer-owned storage for Enterprise Frontier Safeguards (EFS), which is in beta. On Amazon S3, both Anthropic's CloudFormation template and its Terraform file build the IAM roles around a single key, and neither offers a supported path to a second one. A procedure for changing keys does exist, but it covers only IAM roles that you created with your own tooling.

The engineer should first find out how the roles were made. If they came from the template or the Terraform file, the edit is unsupported. If their names are fixed, like `anthropic-efs-ingest`, create a new bucket from the setup file and don't re-register the old one.